Code that treats every item in `response.content` as answer text overlooks that a Claude API response with thinking mixes block types. With the Anthropic Python SDK, the reasoning is read from `block.thinking` and the reply from `block.text`. The field that says which attribute applies is `block.type`, equal to `"thinking"` or `"text"` respectively.

```python
for block in response.content:
    if block.type == "text":
        print("Answer:", block.text)
    elif block.type == "thinking":
        print("Reasoning:", block.thinking)
```